Amazon Bedrock and Claude Managed Agents are two exceptions to how user profile IDs are normally handled. A user profile ID is the `uprof_` value that ties a Claude request to one end customer, and the Claude API reads it from the `anthropic-user-profile-id` header. On Amazon Bedrock, the ID is sent in the request body instead of that header. Claude Managed Agents sessions ignore user profile IDs.